**`plugin_errors` in stream-json output**

`plugin_errors` was added to the init event of Claude Code's headless output in version 2.1.111 (April 16, 2026). It applied to runs using the output format shown below, and it was included when plugins were demoted because their dependencies were unsatisfied. A program reading the stream could therefore learn about those demotions from the init event.

```
--output-format stream-json
```